**We tried the million-token window on Claude Sonnet 4 the week it appeared and felt boxed in by rate limits. Did those ever move?**

They went up two weeks after launch. Beta support for a 1M token context window in Claude Sonnet 4 started on August 12, 2025, on the Claude API and Amazon Bedrock. On August 26, 2025, Anthropic increased the rate limits on that 1M token context window for Claude Sonnet 4. The increase was announced for the Claude API specifically; the note did not name Amazon Bedrock for it. A test run in the first week would have happened under the original, lower limits.